Machine policy must hold the unexpanded `%LOCALAPPDATA%\` path as a `REG_SZ` value before Claude Desktop 4.4212.0 or later uses a per-user OpenSSH client on Windows. A bootstrap server's `sshClientPath` is accepted only if machine policy has the same value, character for character. A value from an admin console organization is rejected even when machine policy matches it. The bootstrap server returns `sshTransport` and `sshClientPath` to Windows devices only, with each backslash written twice in JSON, as in `"%LOCALAPPDATA%\\Programs\\Git\\usr\\bin\\ssh.exe"`.